# Troubleshooting: a Managed Agents MCP tool span has no tool name and no result

**Symptom.** In an OpenTelemetry trace of a Claude Managed Agents session, an `anthropic.mcp_tool_use` span has no tool in its name, no `gen_ai.tool.name` attribute and no `anthropic.tool_result.content`.

**Likely cause.** The Claude API couldn't connect to the MCP (Model Context Protocol) server. Tool spans normally pair `gen_ai.operation.name` = `execute_tool` with the tool's name in `gen_ai.tool.name`. After a failed connection on Managed Agents, that name is whatever the model generated, and it appears only on spans with Full content. The Content attribute `anthropic.tool_result.content` usually records even error results, as a JSON array of content blocks, but this failure is the exception.

**Confirm it with `error.type` on the tool span.**

| Value | Meaning |
| --- | --- |
| `mcp_authentication_failed_error` | Connection failed at authentication |
| `mcp_connection_failed_error` | Connection failed for another reason |
| `tool_error` | The tool's code raised an error, or the tool returned an error result |
| The request's error type | The request failed during the tool use |

**Then read the MCP client spans**, which the API emits for each message it sends to the server. A failed one takes its `error.type` from the first matching case: the JSON-RPC error's `code` (such as `-32602`), then the request's error type if a Messages API request failed first, then `tool_error` for a `tools/call` request or a message about it. A failure while connecting or listing tools on Managed Agents yields the same two `mcp_…` values as above.

**On the Messages API the values differ.** There, a failed connection or tool listing marks the MCP client span `invalid_request_error`, or `tool_error` when the API was connecting for a tool use.